Salesforce standardized on Claude Code across its engineering organization and afterward reported two results: 79% more pull requests merged per developer and 5% fewer total incidents. The figures are Salesforce's own reported numbers. Anthropic cites them in "The enterprise guide to securing coding agents," dated November 23, 2026, as an example of how far enterprises have taken coding agents.